**When something a deployment relies on is archived**

Archiving a dependency of a Managed Agents deployment (beta on the Claude API) can show up as a failed run in `GET /v1/deployment_runs`. An archived agent yields `agent_archived_error`, an archived environment `environment_archived_error`, and an archived workspace `workspace_archived_error`. Referenced vaults and memory stores in that state give `vault_archived_error` and `memory_store_archived_error`. A disabled organization is reported as `organization_disabled_error`. The code is found in `error.type`, next to a readable description in `error.message`.

```json
"error": {
  "message": "message",
  "type": "agent_archived_error"
}
```